`/v1/oauth/` is the path prefix shared by three Claude Platform OAuth (beta) endpoints on `auth.claude.com`. Each one takes `POST` requests that include the app's client authentication parameters:

```text
https://auth.claude.com/v1/oauth/par
https://auth.claude.com/v1/oauth/token
https://auth.claude.com/v1/oauth/revoke
```

The first is the pushed authorization request (PAR) endpoint, the second is the token endpoint, and the third is the revocation endpoint. The authorization endpoint is the odd one out: this approval page, which a person opens in a browser, is at `https://auth.claude.com/oauth/authorize` with no `/v1` segment.